**Comparing your live key policy with the setup page's policy**

When attaching a customer-managed encryption key (CMEK) fails on Claude Platform on AWS, put two policies next to each other: the one on the setup page and the one on your key. A failed attach is where a faulty key reveals itself there, since that platform offers no **Verify** step. You get your key's policy from this command, `aws kms get-key-policy`:

```bash
aws kms get-key-policy \
  --region <REGION> \
  --key-id <KEY_ARN> \
  --policy-name default
```

A difference between the two points to a key policy mismatch.